**Beginner question: I'd like Claude to "say" a fixed sentence in my Rust tests so the assertions are stable. Is there something built in?**

There is a mock client for exactly that. The Anthropic Rust SDK (beta) includes `MockHttpClient`, available once you enable the `test-util` Cargo feature with `cargo add anthropic --features test-util`. Create the mock, queue the reply you want, and get a client from `api.client()`:

```rust
use anthropic::transport::mock::MockHttpClient;

let api = MockHttpClient::new();
api.push_message(Message::mock("Hi!"));

let message = api.client().messages().create(params).await?;
assert_eq!(message.text(), "Hi!");
```

Here `params` is an ordinary `MessageCreateParams` value, and `Message` comes from `anthropic::types::messages`. The `messages().create()` call returns the queued message, so `text()` equals the string you gave to `Message::mock()`.